**Fixes for "Command not found" and "Permission denied"**

If a Claude Code slash command from a plugin reports "Command not found", the suggested step is to confirm that the plugin is both installed and enabled. If the problem is "Permission denied", two things should be checked: the file permissions and the `allowed-tools` setting in the command's YAML frontmatter. These two issue-and-solution pairs make up the Troubleshooting part of the README template published in the command-development skill of the plugin-dev plugin.